Getting the next page of an organization's invites from the Claude API takes one value from the current response. A new request to `GET /v1/organizations/invites` (List Invites) sets `after_id` to the ID of the final item in `data`, which the response supplies as `last_id`. Going back works in the mirror way: `before_id` receives the ID of the opening item in `data`, available as `first_id`.